Amara teaches an evening course on building coding agents and uses Claude Code in her demonstrations. A student asks why Claude Code's plan mode works the way it does, and another asks about the reasoning behind how long conversations get summarized. She wants a reading that gives the designers' reasons, so that she isn't guessing in front of the class.

The claude.com blog post "Lessons from building Claude Code: Prompt caching is everything" is the one to assign. It explains the design rationale for three parts of Claude Code: plan mode, deferred tool loading, and compaction. Prompt caching, named in the title, is how the API reuses the already processed start of a request, and any change in that prefix recomputes everything after it.

The post is at https://claude.com/blog/lessons-from-building-claude-code-prompt-caching-is-everything.